Why does `{"location": "Paris"}` seem to stream without delay from the Claude API while a 20K-token argument stalls the stream for multiple minutes? Both get the same treatment under default settings. The API waits for a whole parameter to be generated, validates it, and only afterwards releases that parameter's fragments as `input_json_delta` events. A city name finishes too quickly for the wait to show, while a very long value does not. This is the default tool-input buffering, and its unit is the individual parameter.